**Right now my system prompt is one long Ruby string holding a product manual. What shape does it need so the Claude API caches it?**

Wrap it in a text block hash and put that hash in the `system_:` array. The block has three keys: `type`, `text`, and `cache_control`, the marker that enables prompt caching.

```ruby
message = client.messages.create(
  model: :"claude-opus-5-6",
  max_tokens: 16000,
  system_: [
    { type: "text", text: long_system_prompt, cache_control: { type: "ephemeral" } }
  ],
  messages: [{ role: "user", content: "How do I reset the device?" }]
)
```

In the Anthropic Ruby SDK the marker belongs on the last block of the `system_:` array. With one block, that's the block shown. If you later split the manual across several blocks, move `cache_control` to the final one.